**Worked example: a non-lawyer asks for a consent ready to sign**

Suppose an operations manager at a US company, recorded as a Non-lawyer in the plugin's practice profile, runs `/written-consent` from the corporate-legal plugin in Anthropic's claude-for-legal repository. She wants a unanimous written consent (a board approval signed by all directors in lieu of a meeting) that appoints a new officer.

At Step 4.5 she is asked whether she has reviewed the consent with an attorney, and she says no. The skill's instruction is that no final signatory-ready consent is produced until she gives an explicit yes. She can still have research done, the house format extracted, and a marked-DRAFT prepared for a lawyer to review.

She also gets a brief for that lawyer. Its risk line names four failures: an invalid consent, breach of fiduciary duty, a signature defect, and a conflict not properly handled. It suggests three questions: whether a written consent is the right vehicle, whether any recitals are missing, and whether the charter or bylaws permit consent for this action.

If she needs to find a lawyer, the skill sends her to the state bar's referral service. A colleague in England & Wales would be pointed to the SRA or Bar Standards Board, one in Scotland, Northern Ireland, Ireland, Canada or Australia to the Law Society, and anyone elsewhere to the local equivalent.

The consent draft that the skill outputs has a separate pre-execution note prepended, which is stripped before signing:

> This is a draft for attorney review, not an executed consent. Executing it binds the entity and becomes a corporate record — a licensed attorney reviews, edits as needed, and takes professional responsibility before it goes out. Do not circulate for signature unreviewed.